**I remember Claude Code having something called routines. Where did they go, and will one still run if my laptop is shut down?**

Routines are now called cloud scheduled tasks. Because these Claude Code tasks run in the cloud, they keep running even when your computer is off, so a powered-down laptop doesn't stop them.

A schedule isn't the only way to start one, since cloud scheduled tasks can also trigger on API calls or GitHub events. You can create them in three places: on the web, in the Desktop app, or in the Claude Code CLI by running this command:

```text
/schedule
```